The claude-tag-oncall charts reference gives each chart a one-line caption whose first part is the takeaway, followed by the time window and the data's source. Every number in a caption must also appear in the message text, so that text and charts never disagree. Titles use plain words naming the finding, never the metric id, and include the date. The axis carries absolute times, and one timezone, named, is used throughout.